**Does a bug-fixing agent suit Claude Sonnet 5.6?**

*We want an agent that picks up small, clearly described tickets, calls our tools and patches the code. It may also need to read a screenshot now and then. Would Sonnet 5.6 be a mismatch?*

That job is close to what the model targets. Anthropic built Claude Sonnet 5.6 for well-scoped coding, agent, and enterprise workloads, and a clearly described ticket is a well-scoped task.

Your plan touches four of its typical uses: bug fixes, targeted code generation, agentic tool use, and visual understanding for the screenshots. The other two typical uses are data analysis and content creation, so the same model is also a candidate if you later add reporting or writing tasks.